Yusuf finished organizing a trade conference and wants to clear the Claude project he used for it. Inside are twenty conversations about venues and vendors, a few of which he may want next year. He expects that removing the project will leave those chats loose in his history.

That expectation is wrong in the new unified Claude experience, which Enterprise admins see as Chat and Cowork unified. Conversations in a project are deleted with the project. This happens in one of two ways: the user deletes the project, or the project and all its conversations have been inactive for the project's retention period under the organization's custom data retention setting.

Yusuf should therefore save whatever he needs from those conversations before he deletes the project. Leaving everything untouched carries the same result if his organization has set a project retention period and it passes.